# Code review: an `env` block in Claude Code project settings

A teammate proposed this `env` block for a repository's Claude Code project settings file:

```json
{
  "env": {
    "CLAUDE_CODE_DISABLE_SHIP": "1",
    "CLAUDE_CODE_DISABLE_PROXY_SCHEME_REPAIR": "1",
    "CLAUDE_CODE_DISABLE_RESPONSE_COMPRESSION": "1",
    "CLAUDE_CODE_DISABLE_SUBSTITUTION_RM_PROMPT": "1",
    "CLAUDE_CODE_DISABLE_UNCHECKED_ACTIONS_ERROR": "1"
  }
}
```

**Line 1, keep.** `CLAUDE_CODE_DISABLE_SHIP` turns off `/ship` and `/steward`. It needs Claude Code v2.1.331 or later.

**Lines 2 and 3, move.** Both are ignored in project and local settings. `CLAUDE_CODE_DISABLE_PROXY_SCHEME_REPAIR` (v2.1.327 or later) makes Claude Code stop at startup when `HTTPS_PROXY` or `https_proxy` holds a plain `host:port`, even when it starts without a terminal. `CLAUDE_CODE_DISABLE_RESPONSE_COMPRESSION` (v2.1.331 or later) requests uncompressed model responses for a proxy that leaves compressed ones unfinished. Please confirm that nobody needs it on a self-hosted runner or with Remote Control, where it is not recommended.

**Line 4, move, and justify.** Claude Code ignores `CLAUDE_CODE_DISABLE_SUBSTITUTION_RM_PROMPT` in any settings `env` block, so it belongs in the environment that launches Claude Code. It removes the critical-path check on a recursive `rm` whose whole target comes from a command substitution, as in `rm -rf "$(cat target.txt)"`. The remaining critical-path checks still run. The minimum version is v2.1.281.

**Line 5, move.** `CLAUDE_CODE_DISABLE_UNCHECKED_ACTIONS_ERROR` (v2.1.337 or later) is read from the launch environment only. It keeps `is_error` false on a `success` result when a `claude -p` or Agent SDK run ends after auto mode couldn't check an action. A `claude -p` run with text or JSON output can still exit with code 1 if auto mode's safety check doesn't run for the session.

The four moved variables can be exported in the shell before `claude` starts:

```bash
export CLAUDE_CODE_DISABLE_PROXY_SCHEME_REPAIR=1
export CLAUDE_CODE_DISABLE_RESPONSE_COMPRESSION=1
export CLAUDE_CODE_DISABLE_SUBSTITUTION_RM_PROMPT=1
export CLAUDE_CODE_DISABLE_UNCHECKED_ACTIONS_ERROR=1
claude
```